An admin may prefer that Claude Office add-in users look at the connection form before chatting, even when the provider configuration is complete. The default behavior bypasses that form whenever all of a provider's fields are set and opens chat directly. To show the form first, prefilled and needing a single click, the admin adds this key to the manifest generated by the claude-for-msft-365-install plugin:

```bash
auto_connect=0
```